**Q: OpenShell issues logged by the openshell-policy quickstart. Full list?**

Its ISSUES.md in anthropics/claude-quickstarts numbers eight, seen on NVIDIA OpenShell 0.1.2 unless marked otherwise:

1. OCSF JSON (structured audit events) is never written under the docker driver.
2. The log stream carries OCSF events as text only.
3. The policy advisor guide never reaches the workload.
4. Draft policies carry both `port` and `ports`, which the prover rejects.
5. `config preflight` passes a docker-driver TLS config that cannot start.
6. A crash-looping gateway leaves a container that blocks its next start.
7. Denied connections are refused, not answered with the documented 403.
8. Docker Desktop needs the gateway on the VM's host network, which is undocumented and a setup trap on macOS.